**When `/.well-known/` returns `404` during Claude connector discovery**

A `404` on the standard `/.well-known/` paths of an MCP server's origin can leave Claude with no way to find the OAuth authorization server for a connector, unless Claude was directed somewhere else. Claude checks those paths for protected resource metadata and authorization server metadata when the server's `401` response gave it no location to follow. The thing missing from that `401` is a `WWW-Authenticate` header that carries a `resource_metadata` pointer.